In clean-data-xls, a spreadsheet-cleaning skill in Anthropic's anthropics/financial-services repository, four issue types are defined as follows. Whitespace means leading, trailing or double spaces. Casing means inconsistent casing in categorical columns, as in `usa` / `USA` / `Usa`. Number-as-text means numeric values stored as text, or a stray `$`, `,` or `%` in number cells. Dates means mixed formats within the same column, such as `3/8/26`, `2026-03-08` and `March 8 2026`.